**M&A data room diligence in Claude Cowork**

M&A data room diligence is a legal use case for Claude Cowork. A data room is the set of deal documents under review, such as contracts, consents, and schedules. Once the room is connected, Claude reads its documents, flags the material issues, and drafts the diligence summary. Every line of that summary is cited to the source document it came from.